The `Verified` lines printed by the cosign check script decide whether a Claude Enterprise MCP tunnel release may be deployed. For each of the chart, the gateway image and the client image, the script's loop runs:

```bash
cosign verify "$@" "$REF" > /dev/null &&
  cosign verify-attestation --type slsaprovenance1 "$@" "$REF" > /dev/null &&
  echo "Verified $REF" || exit 1
```

Here `$REF` is the artifact's address with its digest, and `"$@"` holds the identity and issuer flags. Three lines mean deploying by those digests, with the release copied to a private registry if one is used. Fewer lines mean the release must not be deployed.